The Print.com connector for Claude, which brings Print.com's online-print platform into Claude conversations, provides eight tools. Its marketplace listing from Print.com BV names them as follows:

- `get_orders`
- `get_product_accessories`
- `get_product_info`
- `get_product_presets`
- `get_product_price`
- `get_product_share_url`
- `get_shipping_possibilities`
- `list_products`

Seven of the names begin with `get_`, and `list_products` is the only one that does not.